**Cancelling the main thread without stopping background agents**

A Claude Code user who wants to interrupt the main thread but keep background agents working can press ESC, as of version 2.1.47: the agents continue to run. Stopping all of them is a separate action in that release, done with `ctrl+f` rather than a double press of ESC. Moving between teammates was simplified at the same time. Instead of the pair Shift+Up and Shift+Down, version 2.1.47 uses only Shift+Down, with wrapping.